**Where do I look when sign-in to one of our organization's MCP servers fails in Claude Desktop?**

There are two places. Some sign-in errors for a managed MCP server (one that an administrator configures for the organization) show up directly in Claude Desktop. Others are written to `main.log`, which is in the logs directory on the affected user's device, so collect the file from that machine. If you suspect a network problem, search `main.log` for the `[error]` line that contains both the server's name and the word `failed`. An HTML block page from your network starts at that line, and the message `Unexpected content type: text/html` is also recorded on it.